Browser or device permissions and lifecycle ordering are often behind a black self-view or video that fails to render in a Zoom Video SDK app. Differences between browsers, meanwhile, matter when the complaint is freezing, latency or performance. Both observations are made by the partner-built Zoom plugin for Claude, in the symptom bucket step of its reference "Video SDK Triage Intake (What to Ask First)".